**Q: In a Claude Managed Agents grant, is "the issuer" Anthropic or me? A teammate and I keep talking past each other.**

You may both be right, because accepting workload authorization grants (beta, available by request) involves two issuer URLs. A grant is the short-lived JWT that Anthropic sends your OAuth token endpoint to identify an agent.

The **customer issuer** is an Anthropic URL. It identifies a customer, meaning the organization that runs the agents, and it starts with `https://identity.anthropic.com/issuers/`. It appears in the grant's `iss` claim.

**Your server's issuer** is the URL that identifies your own authorization server, such as `https://auth.example.com`. The grant's `aud` claim must match it.

When you discuss the setup, say "customer issuer" or "our server's issuer" so that it's clear which URL you mean.